Phased rollouts leave teams waiting their turn, which is why Anthropic advises uniting the organization in a single launch event for Claude Code. Developers from the earlier pilot group serve as mentors there, passing on their prompts and techniques. Anthropic says the resulting network effects speed up both adoption and organic learning. The event is a kick-off hackathon, the second of three rollout steps in the guide "Scaling agentic coding across your organization."